**Q: Can I override any agent field per session with `agent_with_overrides`? I added one to the road trip planner and thought that was allowed.**

Only five fields can be overridden. The Claude Managed Agents `agent_with_overrides` selector accepts overrides for `model`, `system`, `tools`, `mcp_servers` and `skills`. Any other key gets a 400 with `agent_field_not_overridable`. That error also tells you the org's gate for the feature is open, since a closed gate rejects the selector with a different message. In the road trip planner quickstart (anthropics/claude-quickstarts), this error happens only if someone edited the `sessions.create` call in `src/app/api/session/route.ts`. Remove the extra key from that call to fix it.